To analyze a bond futures basis, Claude first needs facts about the contract itself: its fair price, its delivery dates, its DV01 (value change per basis point), the delivery basket with conversion factors, and the identifier of the cheapest-to-deliver (CTD) bond. In the LSEG Financial Analytics Plugin, the `/analyze-bond-basis` command has Claude obtain all of these in its second step, by passing the future's RIC (instrument code) to the tool `bond_future_price`.